# Code Review: WebFetch Rules in a Claude Code `settings.json`

**Goal stated by the author:** let Claude fetch any page without prompts, and leave unchanged the hosts that sandboxed commands can reach.

```json
{
  "permissions": {
    "allow": ["WebFetch(domain:*)", "WebFetch(domain:example.*)"]
  }
}
```

**Comment 1: the first rule grants more than you want.** `WebFetch(domain:*)` in `allow` removes the fetch prompt, but it also lets sandboxed commands reach any host that your sandbox settings don't refuse. The bare form, the tool name with no `domain:` part, removes the prompt and leaves sandbox reach alone.

**Comment 2: the second rule is redundant, and narrower than it looks.** A `*` that isn't a leading `*.` or a bare `*` can't cross a dot. This rule matches `example.org` and doesn't match `example.evil.com`. Both wildcard rules also need Claude Code v2.1.172 or later to match fetches.

**Suggested replacement:**

```json
{
  "permissions": {
    "allow": ["WebFetch"]
  }
}
```

With this file, Claude fetches pages without asking. A sandboxed `curl` against a host outside the sandbox allowlist still prompts for that host, because the bare rule added nothing to the allowlist. Auto mode behaves differently: there Claude names the host in the command's per-command allowed domains, and the classifier reviews it.

**Author's question: what happens if we later move one of these to `deny`?**

The two forms differ there as well. `"deny": ["WebFetch"]` removes the `WebFetch` tool and has no effect on the hosts sandboxed commands can reach. `"deny": ["WebFetch(domain:*)"]` keeps the tool, refuses every fetch, and leaves sandboxed commands unable to reach any host.